The Claude 4 Invite Contest was a referral sweepstakes that Anthropic ran for existing Claude users. Participants invited friends and family to try Claude 4, and successful referrals entered them into a drawing. The prize was four months of the Max plan for the Claude apps, valued at $400. Entry was limited to Free, Pro and Max plan users aged 18 or older in a set list of countries and regions, and winners were chosen at random.